**Q: If we hook up several SSO providers to Claude, how does an employee end up at the right login?**

The email domain decides. When a Claude parent organization has multiple identity providers (SSO applications such as an Okta app integration or a Microsoft Entra ID enterprise application), each user signs in through the one assigned to their email domain. Someone at contoso-partners.com might go through Microsoft Entra while a colleague at northwind.com goes through Okta. Users who are able to use more than one identity provider choose between them when they sign in. This behavior belongs to the multiple identity providers beta, available to parent organizations enrolled in centralized management on Enterprise plans and Claude Platform.